Logs from a podcast-advertising script studio show something odd: one agent halted for lack of money at 14:02:10, yet a sibling agent delivered a paragraph several seconds later. The developer suspects the limit leaks.

This is normal for a Managed Agents multiagent session (beta) with a session budget. All threads, the session's parallel lines of agent work, share one dollar cap, but they pause independently as it is reached. One thread can already be paused at `budget_reached` while another is completing its in-flight request. The platform stops issuing new model requests at the cap and lets a request already underway finish, so the session's `usage.list_cost` can read a fraction past `max_list_cost`.

The studio's code should not treat the first thread's pause as the end of all output. Changing or removing the budget with a session update resumes the work that the budget paused.